A workplace request full of nicknames and acronyms has to be decoded before anyone can act on it. Claude is directed to look first in CLAUDE.md, a compact "hot cache" intended to cover 90% of cases. A term missing there is searched for in `memory/glossary.md`. When richer detail is needed, Claude opens `memory/people/` and `memory/projects/`. If the term is still unknown, it asks the user and learns the answer. This four-step order comes from the memory-management skill of Anthropic's productivity plugin, in the anthropics/knowledge-work-plugins repository, which says the decoding always comes before acting.